**Image input for Claude with Amazon Bedrock**

Claude's vision capabilities let a message carry pictures as well as words. With an image in the conversation, Claude can be asked to analyze it, compare it with another image, count the objects in it or carry out other visual tasks. Applications built on this range from document analysis to automated assessments.

When Claude is used with Amazon Bedrock, a user message is a list of message parts. A text part holds written instructions, and an image is another type of part in the same list. Each image needs its own image part, so three photos require three image parts.

The Claude Academy course "Claude with Amazon Bedrock" gives these limits:

| Limit | Value |
|---|---|
| Images per request | Up to 20, counted across all messages |
| Image size | 3.75MB maximum |
| Height or width | 8000px maximum |

The first limit applies to the request as a whole. A request whose earlier messages already contain 15 images has room for five more.

Images also count as tokens, and the count depends on pixel dimensions. The same course states the formula as:

```
tokens = ⌈width / 28⌉ × ⌈height / 28⌉
```

The brackets ⌈ ⌉ mean rounding up to the next whole number, and each dimension is rounded before the two are multiplied. For a square image of 1000px by 1000px, 1000 / 28 is about 35.7, which rounds up to 36, so the image counts as 36 × 36 = 1,296 tokens.